**Briefing: Zoom Virtual Agent OAuth scopes**

*Where the list lives.* The partner-built Zoom plugin for Claude, published in anthropics/knowledge-work-plugins, has an oauth skill with a reference that matches Zoom API endpoints to their granular OAuth scopes.

*Layout.* Scopes for Zoom Virtual Agent (ZVA) start with `zva:` and fall into two groups, Knowledge Management and Report. No ZVA scope in the reference has a `:master` variant.

*Articles.* Five Knowledge Management endpoints deal with articles, and each is listed with a plain scope and the same scope ending in `:admin`. Get articles uses `zva:read:list_km_articles`, while the singular Get article uses `zva:read:km_article`. Create article uses `zva:write:km_article`, Update article uses `zva:update:km_article`, and Delete article uses `zva:delete:km_article`.

*Sync.* The remaining two Knowledge Management endpoints are listed only with `:admin` scopes. Get sync takes `zva:read:km_kb:admin`. Create sync request takes `zva:update:km_kb:admin`, which is an update scope rather than a write scope, even though the endpoint name begins with "Create" and Create article maps to `write`.

*Reports.* All five Report endpoints are listed with read scopes in the `:admin` form alone:

| Endpoint | Scope |
|---|---|
| Get ZVA engagements | `zva:read:list_engagements:admin` |
| Get ZVA query details | `zva:read:list_queries:admin` |
| Get ZVA Surveys | `zva:read:list_surveys:admin` |
| Get ZVA variable details | `zva:read:list_variables:admin` |
| Get ZVA transcripts | `zva:read:list_transcripts:admin` |

Of the twelve ZVA endpoints, the five article endpoints have a plain form and the other seven are admin-only.